Kwame, new to a team that builds agent tooling, copied two IDs out of a URL and passed them to a method in the same left-to-right order. Python rejected the call with a `TypeError`.

The nested beta resources of the Anthropic Python SDK, such as environment work items, Managed Agents session resources and session threads, follow a fixed argument order. A method that acts on one item takes that item's ID first, and the parent's ID must be passed by keyword. A method that acts on the whole collection takes the parent's ID as its first positional argument.

```python
# One item: own ID first, parent by keyword
thread = client.beta.sessions.threads.retrieve(thread_id, session_id=session_id)

# Whole collection: parent ID first
resources = client.beta.sessions.resources.list(session_id)
work = client.beta.environments.work.poll(environment_id)
```

With `client` as the SDK client, the first call reaches `/v1/sessions/{session_id}/threads/{thread_id}`, even though the session comes first in that path.